Over a busy thesis season, a university lab manager named Sofia topped up her personal Claude account twice. She bought one batch of credits directly from Anthropic and another inside the Claude app on her phone. Now the lab has a Claude Team plan, and she is working out what she will get back when she moves her account.

The answer depends on where each purchase was made. When a personal Claude account is migrated to a Team or Enterprise organization, credits bought directly from Anthropic are refunded. Credits bought in the mobile apps aren't. So Sofia can expect money back for the first batch and none for the second. Unless an admin has claimed her account, she also doesn't have to move right away: she can keep both accounts and start the migration later from Settings > Account.